The error text for a failed span export from the Claude API is one hover away in the Claude Console. Find the OpenTelemetry destination, look at its **Delivery** column, and move the pointer over the state. For a destination marked **Failing**, you get the most recent error, which points to a likely cause. For one marked **Disabled**, you get the reason. The API disables a destination after a `3xx` redirect or after all deliveries fail for 24 hours.